`"status": "failed"` on a `tool_result` block is how a Claude async tool loop answers a tool call with missing or invalid input. The loop checks the input first and returns the block without starting any background work. This Python check covers a tool that needs a string `package`:

```python
package = tool_input.get("package")
if not isinstance(package, str):
    return {
        "type": "tool_result",
        "tool_use_id": tool_use_id,
        "content": "Missing input: package",
        "status": "failed",
    }
```

Here `tool_input` is the call's input and `tool_use_id` identifies the call.